Keeping the SDK Secret out of frontend code is a firm rule when embedding Zoom meetings in a web app. The JWT signature needed to join therefore comes from a backend server, which the browser asks for it. Choosing a different view does not remove this step, since Client View and Component View of the Zoom Meeting SDK for Web each require the backend-generated signature.